A `PostToolUse` hook (one that runs after a tool call) that receives little or no output from a command containing `sleep` is seeing an effect of Claude Code 2.1.349, released December 16, 2026. That version stopped blocking long `sleep` commands on any provider and let them run, sending them to the background once they hit their timeout or once you sent a message. The missing output came from that move. The workaround was `CLAUDE_CODE_DISABLE_BACKGROUND_TASKS=1`, though it disables all background tasks, not only these.